**`--scaffold` and `--keep-temp` in `claude plugin eval`**

`--scaffold` tells Claude Code's `claude plugin eval` command to run the `scaffold_script` of each test case in a plugin's eval suite. `--keep-temp` keeps the sandbox directory of every run and prints its path, so you can debug what Claude produced. Both flags are off by default, so each has to be passed explicitly. The eval command is available in Claude Code v2.1.269 or later.